Niklas Gustavsson, Spotify's Chief Architect and VP of Engineering, gave two figures when Anthropic's Boris Cherny asked on Office Hours how Spotify measures return on investment (ROI) from AI. Spotify was seeing an improvement of more than 75% in pull request (PR) frequency that it could directly attribute to AI tooling. He also said he thought 73% of PRs were by then directly attributed to being AI-authored. Gustavsson described the measurement as relatively easy, with very clear signals.